A bakery's agent accepts incoming orders in a delivery marketplace's web portal, where the order feed redraws constantly. When the requested button no longer exists, the developer's code does nothing and reports success, so orders sit unaccepted.

The Claude API can't detect a stale or unknown element reference in the browser use tool (`browser_toolset_20260801`). References such as `ref_3` are assigned and tracked by the application's executor, and they lapse when the tab navigates or its DOM changes materially. The executor has to report an unrecognized one with an error result:

```json
{
  "type": "tool_result",
  "tool_use_id": "toolu_01D7FLrfh4GYq7yT1ULFeyMV",
  "toolset_name": "browser",
  "is_error": true,
  "content": "Error: ref_3 is stale or not found on the current page. Re-read the page to get fresh references."
}
```

Claude, `claude-haiku-5-5` in this portal, then reads the page again. Later calls in the same turn are halted rather than run.